While debugging, a developer may worry that an agent in Claude Managed Agents (beta) got an empty answer from its advisor model, since the client shows no advice text. The agent may well have the full guidance: with an advisor whose policy is to redact, the advice is read server-side and hidden from all client surfaces alike. Claude Opus 5.6 is such an advisor. The sign of this case is message content equal to `[{"type": "redacted"}]`.